A neighborhood events calendar fills itself from flyers that organizers upload as PDFs. Some use swirling display lettering, others put pale text over a busy photo, and a few were exported upside down. The developer keeps rewording the prompt and hasn't looked at the files.

With PDF support on the Claude API, the quality of the document affects the results. Every page reaches Claude as an image together with its extracted text, and the feature relies on vision capabilities, with the same limitations as other vision tasks.

Three best practices concern the file. It should use standard fonts. Its text should be clear and legible. Its pages should be rotated to proper upright orientation.

For the calendar, this means turning inverted pages upright before the request is sent, and adding upload guidance that asks organizers for ordinary typefaces and readable lettering.